A sports news site routes jobs to different Claude models, and every job must return match data as JSON in a set shape. The developer maintaining the router needs an allowlist so that no job goes to a model that can't do this.

The matching feature is structured outputs, which returns JSON following a schema. These model IDs support it:

- **Fable:** `claude-fable-5-2`, `claude-fable-5-1`, `claude-fable-5`
- **Mythos:** `claude-mythos-5-2`, `claude-mythos-5-1`, `claude-mythos-5`, `claude-mythos-preview`
- **Opus:** `claude-opus-5-6`, `claude-opus-5-5`, `claude-opus-5`, `claude-opus-4-8`, `claude-opus-4-7`, `claude-opus-4-6`, `claude-opus-4-5-20251101`
- **Sonnet:** `claude-sonnet-5-6`, `claude-sonnet-5-5`, `claude-sonnet-5`, `claude-sonnet-4-6`
- **Haiku:** `claude-haiku-5-5`, `claude-haiku-4-5-20251001`

That makes twenty models for the allowlist. Two of the IDs carry a date suffix, `claude-haiku-4-5-20251001` and `claude-opus-4-5-20251101`, and should be entered in full. Each of the five model families has at least two entries that the router can use for match data jobs.